**Which worker reaches the data vendors**

The manager of a bank's market data subscriptions hears that a new agent will draw on CapIQ and Daloopa. He wants to know which part of it connects to those services and what that part can do.

In the Model Builder managed-agent template from Anthropic's anthropics/financial-services repository, that part is `data-puller`, one of three leaf workers among which the job is split. Its connectors to CapIQ and Daloopa are read-only, and its tools are `Read` and `Grep`. It has no `Write`, because the template gives that tool to exactly one worker, `builder`.

No other leaf worker has connectors: both `builder` and `auditor` are listed with none. At deploy time the team exports `CAPIQ_MCP_URL` and `DALOOPA_MCP_URL` before running `../../scripts/deploy-managed-agent.sh model-builder`.